**Before assuming a no-thinking mode exists**

A developer with a latency-sensitive endpoint might want replies with no reasoning step and might assume that what worked on one Claude model will carry over to the next. That assumption needs verifying each time. The ability to switch reasoning off depends on which model handles the request, and can also depend on the effort level chosen. Anthropic's per-model listing of thinking types for the Claude API is where to confirm whether, and at which effort levels, thinking can be turned off.